The "Share" button in the upper right corner of a chat in a Claude project creates a shareable link: click it, then click "Share" again in the pop-up. Chats within a project are not shared by default, so this step is needed. The link is a snapshot containing all messages sent before sharing, including any artifacts. Messages sent afterward remain private by default. This describes chats in classic projects on Team and Enterprise plans.